**From v0 to next directions: three growth paths in launch-your-agent**

Each of the seven archetypes in the examples bank of launch-your-agent, Anthropic's Claude Code skill for Claude Managed Agents, has the same three parts: a v0 to build today, an official cookbook or doc, and natural next directions. The full set is Data analyst, Ops responder with approval, Document-producing analyst, Engineering agent (issue → PR), Assistant that remembers your users, Recurring compliance / digest scan, and Specialist team. Three of them are traced here from today to later.

**Document-producing analyst**
- Today: The agent handles a research or finance task whose deliverable is a graded artifact, for example a DCF (discounted cash flow) model in .xlsx judged against a rubric.
- Basis: The DCF example appears in the Outcomes and Skills docs.
- Later: The founder can add file-based rubrics, pptx/docx variants, and a recurring refresh on a deployment.

**Assistant that remembers your users**
- Today: A customer-facing helper keeps a memory store, which builds up each user's preferences from one session to the next.
- Basis: The pattern comes from the CMA_remember_user_preferences cookbook.
- Later: Each end user gets one memory store and one vault (a holder for credentials), and Dreams is used to consolidate.

**Specialist team**
- Today: A coordinator hands work to a small roster of scoped specialists for research, review and writing, which run in parallel.
- Basis: The CMA_coordinate_specialist_team cookbook supplies the design.
- Later: Each specialist gets its own model and tools, and an escalation tier runs on Opus.